A video-editing service has an agent that hands off a long render and then shows no activity for many minutes, although its status still says it is working. The developer wants to add a tool and reasons that, since the agent is only waiting, a quick interruption costs nothing.

The cost is real. In Claude Managed Agents (beta), a session with async tools can stay `running` while the agent does nothing but wait. Updating the agent's `tools` or `mcp_servers` requires the `idle` status, and the way to get there from `running` is a `user.interrupt` event. Interrupting in this state ends the work that the agent is waiting for, which here is the render.

He has to weigh the two. If the render matters more, he holds the update until the session becomes `idle` without an interrupt. If the tool change is urgent, he interrupts and accepts losing the pending work.